**There are four Pythons in the Managed Agents cloud sandbox. For a quick NumPy and Matplotlib script, does it matter which I pick?**

It does. Use `python3`, which in a Claude Managed Agents (beta) `cloud` sandbox is Python 3.11. The common libraries are pre-installed for that default interpreter alone: NumPy, pandas and Matplotlib for data, and openpyxl, python-docx, python-pptx and pypdf for documents.

```bash
python3 plot.py      # Python 3.11, common libraries available
python3.12 plot.py   # Python 3.12, common libraries not pre-installed
```

Python 3.10, 3.12 and 3.13 are installed too, each run by its own command such as `python3.12`. None of those three has the common libraries pre-installed, so a script importing NumPy would need it installed for that interpreter first. Self-hosted sandboxes have only what your worker provides.